**Q: A user says auto-connect to our MCP server failed a dozen times this morning, yet the activity feed shows one failure. Are events being dropped?**

That can be normal behavior. In the Claude Compliance API's `GET /v1/compliance/activities` feed, `mcp_server_managed_auth_token_exchanged` reports the outcome when a user attempts to obtain an access token for an MCP server through enterprise managed authorization (auto-connect). Repeated failures with the same cause may be reported once until the cause changes, so the number of events is not a count of attempts.

Requests refused before a token exchange is attempted are not reported at all, with two exceptions: the `connector_scope_not_granted` and `identity_assertion_refused` failures, which appear under the event's `error_type` field.